The multi-module port keys in the Rivet SDK reference of the partner-built Zoom plugin for Claude give each Rivet module a separate `.env` variable. They are `RIVET_CHATBOT_PORT` for Chatbot, `RIVET_TEAMCHAT_PORT` for Team Chat, `RIVET_USERS_PORT` for Users, `RIVET_MEETINGS_PORT` for Meetings, `RIVET_PHONE_PORT` for Phone, `RIVET_ACCOUNTS_PORT` for Accounts and `RIVET_VIDEOSDK_PORT` for Video SDK. All seven are marked as applying to multi-module setups. The plugin's example file sets two of them:

```env
RIVET_CHATBOT_PORT=4001
RIVET_TEAMCHAT_PORT=4002
```